# Where an MCP tunnel leak response branches off in Claude Enterprise

The steps for a leaked setup or connect token assume a narrow situation, and at several points they send the team elsewhere.

The earliest branch depends on the tunnel itself. If its page shows a **Beta** badge or a **Beta token**, or lacks a **Connect tokens** section, the team starts with the research preview tunnel response. This case comes ahead of any other.

Scope is the second branch. The leaked-token steps handle one kind of exposed token, and their last step, deploying new connect tokens, is for connect token leaks only. When both kinds of token could be exposed, or anything else such as stored keys, a host or an Owner's account, the team checks when to respond to a compromise.

A third branch leads to the Anthropic account team and concerns a certificate authority (CA) that nobody recorded. Three conditions must all hold: one of the cases where a proxy may serve an unprinted old or new CA applies (a return to the old CA counts), a running proxy might still serve that CA, and no record of its fingerprint exists. The Owner then revokes no certificate on the tunnel, contacts the account team, and still checks the tokens. That CA accounts for one certificate in the comparison.

The last branches come when the Owner compares **Certificates** with the engineer's list and checks each token, taking the first case that matches. A certificate or token that no cluster or host uses and no Owner recognizes is revoked unless the unrecorded-CA rule forbids it, and the compromise procedure follows regardless. If the organization's own CA was revoked, calls fail until it is replaced, and a connect token leak means deploying new connect tokens beforehand.